**Q: I assumed Claude was already sorting inbox messages for doctors in Elation Health's EHR. Has that shipped?**

Anthropic's customer story describes inbox handling as something Elation Health was investigating, not a released feature. The company named three directions beyond its Clinical Insights chart summaries. It was exploring how Claude could help reconcile external documents and historical data to keep charts complete with less manual effort. The team was investigating how Claude could help triage and route inbox messages more efficiently. It was also working to surface proactive insights across more parts of the electronic health record (EHR), so that clinicians could see relevant context without initiating a search each time.